**Q: I'd like my reps to use my Claude territory project, but I'm hesitant because I thought they'd be able to read all my conversations in it. True?**

No, sharing a project doesn't share your chats in it. What your team can open is the project's files, so leave out any customer file they shouldn't see. Project sharing is available on Team and Enterprise plans. A project is a set of files and instructions that every chat started in it uses, and sharing one puts everyone on the same material. With common stage definitions, for example, a stage means the same thing in each deck a manager reviews.